A logistics company screens what its dispatchers send to Claude. Its developer wants a small service that says yes or no to each request, and wonders whether each answer needs its own status code.

Inference hooks, available only to Claude Enterprise organizations, cover this. The company runs an AI security server, an HTTPS service that Anthropic calls with a signed `POST` for each governed request. Both outcomes go back as HTTP 200 with a JSON verdict body, and the required `action` field tells them apart. To let inference or a file proceed:

```json
{
  "action": "allow"
}
```

To reject inference or the file:

```json
{
  "action": "deny",
  "deny_reason": "Requests about this topic are blocked by dispatch policy.",
  "reference_id": "scan_01HXPT4R9V"
}
```

Only `"allow"` and `"deny"` are valid values for `action`.